**A planning conversation about trying MCP tunnels**

**Priya:** Our inventory MCP server runs on an internal machine, and I want Claude to call it. Do we have to open a public port?

**Marek:** With an MCP tunnel on Claude Platform, no. Claude can call a private MCP server while nothing listens on a public port. The feature is a research preview, though, so someone has to request access first at https://claude.com/form/mcp-tunnels.

**Priya:** What is the fastest way to see one working?

**Marek:** The quickstart. It pairs Docker Compose with manual credential provisioning, which is the shortest path for local testing.

**Priya:** How much is there to run?

**Marek:** The tunnel stack is two containers: the proxy, called `mcp-proxy` in the Compose file, and `cloudflared`. A sample MCP server runs next to them, so we can test before touching the inventory server. With all of it up, Claude reaches the sample at `https://echo.<your-tunnel-domain>/mcp`.

**Priya:** I noticed an option named **Set up programmatic access** when creating a tunnel in the Claude Console. Should I enable it?

**Marek:** Leave it off for this trial, since the quickstart takes the manual route. We copy the tunnel's Domain and Token from the Console ourselves, generate a certificate authority, and upload its certificate.

**Priya:** If the trial goes well, is that same setup what we ship?

**Marek:** For production, Anthropic has two separate guides, Deploy with Helm and Deploy with Docker Compose. The second shares a tool with the quickstart but is its own guide, so we would pick one of those two.